**Keeping flag-driven behavior steady for sessions that don't fetch flags**

Some Claude Code sessions take their feature-flag values from the installed version because they don't fetch flags from Anthropic. Cloud-provider sessions and sessions with telemetry turned off are examples. An administrator who wants that behavior to stay fixed has to keep those developers on the same release, since an upgrade can bring changed defaults with it. The control is therefore the version pin itself: `requiredMaximumVersion`, or `DISABLE_UPDATES` when the organization delivers Claude Code through its own channel.